**Q: We'll want to show how much attack surface went away. What does the Claude Security plugin actually measure?**

Stage 1 (Default Attack Surface Reduction) of the plugin's attack-surface-analysis skill says to "report numbers, not adjectives." Claude reports:

- lines of code (LoC) that the gate patches would make unreachable, determined by reading, both absolute and as a percentage of core LoC;
- entry points that the gates would close, out of the total;
- each candidate's axis movement, such as pre-authentication to post-authentication, 0-click to 1-click, or default-reachable to explicit opt-in;
- what the regression suite covers, by functionality, and that it has not been run.

Claude also records what it counted as "core", because the percentage is meaningless without it.